`Anthropic::Helpers::*` is the namespace for hand-written features in the Anthropic SDK for Ruby. The short public names are alias shims, small files at the top of `lib/anthropic/`: `streaming.rb` gives `Anthropic::Streaming` and `bedrock.rb` gives `Anthropic::BedrockClient`. The other shims are `vertex.rb`, `aws.rb`, `bedrock_mantle.rb`, `google_cloud.rb`, `foundry.rb`, `input_schema.rb` and `mcp.rb`. A new public helper needs three additions besides its code: a shim, its rbi and rbs signatures, and a mention in `helpers.md`.